**There's a project I send a fix to maybe twice a year, and I really don't want to clone it and install its whole toolchain again. Can Claude Code help without all that?**

Yes, use a Claude Code cloud session, which runs on cloud infrastructure and not on your machine. You can start a task on any GitHub repository you have access to, with no local clone and no development environment to set up. The requirement is access: the repository has to be one your GitHub account can reach. Occasional contributions like yours are a natural fit, and so is poking around a codebase you are still getting to know, since neither case justifies a full local setup.